**Design note: choosing the Google Cloud project for an EFS bucket**

*Context.* With customer-owned storage, Enterprise Frontier Safeguards (EFS, in beta on Claude Platform) writes Sealed Safety Data to a Google Cloud Storage bucket in a project that you pick. The setup also prepares that bucket for Transcripts and Safety Cases.

*Who can reach the contents.* Project roles extend to every bucket in the project. A person with the Viewer role can download the objects, Transcripts and Safety Case files included. Those files are not sealed, which means whoever downloads them can read them. Editor and Owner add the power to change or delete objects. Share a project among several Anthropic organizations only if that access is acceptable to you.

*What Anthropic needs to reach.* A VPC Service Controls perimeter must carry an ingress rule that lets Anthropic's accounts through to `storage.googleapis.com`, from any source. IP filtering and IAM deny policies can't cover those accounts.

*How long data stays.* The bucket's lifecycle rules delete a Sealed Safety Data object after it reaches 28 days of age and remove it permanently a day or more later. Two storage constraints need a look during setup: `constraints/storage.softDeletePolicySeconds` has to allow 0, and `constraints/storage.retentionPolicySeconds` must not apply to the project.

*Key and location.* `constraints/cloudkms.allowedProtectionLevels` has to permit `HSM`, `constraints/gcp.restrictCmekCryptoKeyProjects` has to permit the project, and `constraints/gcp.resourceLocations` has to permit the bucket's region.